**Scribd and Claude: what's the use case?**

Metadata generation. Scribd, Inc. uses Claude to produce high-quality metadata for millions of documents that its users have uploaded. Metadata here means the information attached to a document to describe it, such as a title, a description or a category. Anthropic's case study on Scribd, Inc. names two purposes for the work: improving content discoverability, so that people can find relevant documents, and driving user engagement across the company's global platforms.